Every morning, a museum audio-guide company runs a script that calls two endpoints, one for the organization's caps and one for a workspace's custom caps, and stitches the answers together by hand. The merge code keeps breaking.

The Rate Limits API, part of Claude Platform's Admin API, does this merge itself. Its workspace list endpoint normally returns only overrides, the values set on that workspace. Adding the optional query parameter `include_inherited` also brings back the values inherited from the organization, so one request covers everything that applies:

```
/v1/organizations/workspaces/{workspace_id}/rate_limits?include_inherited=true
```

Leaving the parameter out is the same as sending `false`. It must be a boolean; any other value gets a 400 error. The call needs Admin API credentials, and a key scoped to a single workspace doesn't work.